The browser extension of a small airline loyalty program shows Claude's answer in a toast notification. Some toasts come up blank, and the blank ones all belong to responses for which the API fetched a tool list from the program's points server.

The extension uses the MCP connector on the Claude API with the beta header `mcp-client-2026-09-15`. Under that beta, a response for which the API fetched a server's tool list begins with one `mcp_tool_listing` block for each server fetched, so `content[0]` can be a listing instead of the model's output. With two servers fetched there are two such blocks, which means jumping to index 1 is not safe either. Filter by type:

```python
# body is the parsed JSON response
blocks = [b for b in body["content"] if b["type"] != "mcp_tool_listing"]
first = blocks[0]
```

Filter only for display; send the assistant message back to the API as it came, listings included.